A competitor-research assistant gives Claude a web browser alongside a custom tool for saving notes. Its loop hands every tool request to the browser driver, including the note-saving ones that the driver knows nothing about.

The beta browser toolset in Anthropic's Python and TypeScript SDKs offers a direct way to sort them. The driver, a subclass of `BetaAbstractBrowserToolset20260801`, exposes the name of its toolset, and a hand-written loop keeps only the `tool_use` blocks in `response.content` whose `toolset_name` field equals it. In Python the driver's property is `browser.toolset_name`:

```python
calls = [
    block
    for block in response.content
    if block.type == "tool_use" and block.toolset_name == browser.toolset_name
]
```

TypeScript spells the driver's property `browser.toolsetName`, while the field on the block stays in snake case, so the test reads `block.type === "tool_use" && block.toolset_name === browser.toolsetName`. The calls that pass go to `tool_result` (TypeScript: `toolResult`).